**Old sample size output must be ignored**

An earlier run can leave a `waypoints/02_sample_size_calculation.json` behind even though no sample size calculation was performed this time. Claude's instructions rule that old file out. The enrollment target taken from similar trials stands in at every point where calculated results would appear, and any report that the calculation was completed or the file created becomes a statement that the calculation was not performed. The clinical-trial-protocol skill in the anthropics/life-sciences repository records this outcome by having `sample_size_calculated` set to false.